A freight company is moving its route-planning assistant from direct Messages API calls to Managed Agents. The old code caps its reasoning target at 10,000 tokens per request, and the developer keeps hunting for the place to carry that number over.

No such place exists. The old setting is extended thinking, written as `thinking={"type": "enabled", "budget_tokens": 10000}` in Python, and a developer can set that budget only on the Messages API. Managed Agents doesn't offer extended thinking with a developer-chosen `budget_tokens`.

The control to use in Managed Agents is effort, set on the agent's model. The developer leaves the token number behind and sets effort instead. Managed Agents handles the thinking mode itself: on Claude 4.5 models it enables manual thinking with a fixed, unchangeable budget, and on newer models it uses adaptive thinking.